An IT lead at a furniture retailer has paired his Slack workspace and reached the last setup screen, but the final button won't respond to clicks.

He is on the launch step for Claude Tag, which puts Claude in Slack channels for Team and Enterprise plans. When that step lists public channels from the paired workspace, **Launch Claude Tag** remains unavailable until at least one is selected. Picking a pilot channel fixes it. Claude joins every selected channel at launch, so people there can tag it immediately.

The launch step doesn't always show a channel list. Without one, there is nothing to select: he launches, opens a channel in Slack, and runs:

```text
/invite @Claude
```